Allowed, denied, or paused for approval: in the Claude Managed Agents beta, one permission policy can produce any of these results depending on the server's evaluation of the call. Safe calls go ahead the way `always_allow` would let them. High-risk calls are refused. If the evaluation ends without a determination, the call waits for you just as an `always_ask` call would. The policy with these three possible results is `auto`.